`aws-external-anthropic:CreateBatchInference` and `aws-external-anthropic:CreateFile` are the two IAM actions that a feature lockdown denies on Claude Platform on AWS. `CreateBatchInference` authorizes `POST /v1/messages/batches`, and `CreateFile` authorizes `POST /v1/files`. When a Deny statement lists both actions and sets `Resource` to one workspace ARN, that workspace stops accepting new batches and file uploads from the principal under the policy. Synchronous inference stays available, since `POST /v1/messages` is authorized by a separate action, `CreateInference`, which the Deny statement does not mention.